**Q: Claude Opus 5.6 can pick up reasoning from Claude Opus 5.5, so I assume it works the other way too if we roll back?**

It doesn't. No other model can use reasoning produced by Claude Opus 5.6, and that includes Claude Opus 5.5. The rule holds for a rollback, and it also holds for a refusal fallback, where a request that Claude Opus 5.6 declined is retried on a different model.

The reasoning isn't gone for good, though. If the conversation later returns to Claude Opus 5.6, the model reads its own thinking blocks again. Keep sending the whole history through every switch: the API drops the blocks that the current model can't read, and those dropped blocks aren't billed.